Logging, the Model Context Protocol (MCP) feature that lets servers send structured log messages to clients, has six types deprecated by SEP-2577 (created 2026-04-14, Final). `LoggingLevel` is the syslog severity level enum. `SetLevelRequestParams` holds the parameters for `logging/setLevel`, `SetLevelRequest` is the client-to-server request to set the level, and `SetLevelResultResponse` is the JSON-RPC response wrapper. `LoggingMessageNotificationParams` holds the parameters for the log message notification, and `LoggingMessageNotification` is the server-to-client log message. All six remain defined during the deprecation period.